**My repo root has both `marketplace.json` and `plugin.json` inside `.claude-plugin`. I figured `claude plugin validate .` only looks at one of them. Which one?**

On Claude Code v2.1.289 or later, it looks at both. When the directory holds a `.claude-plugin/marketplace.json` and a `.claude-plugin/plugin.json`, the command validates the marketplace and also the plugin's manifest and component files.

```bash
claude plugin validate .
```

The general order for a directory is as follows:

1. `.claude-plugin/marketplace.json`, when it exists
2. Otherwise `.claude-plugin/plugin.json`
3. Otherwise the component files, meaning skills, agents, and commands

The marketplace manifest therefore comes first. Validating both manifests in one run requires v2.1.289 or later, so check your Claude Code version if you rely on that behavior.